A game developer, Kofi, hands Claude Code a refactor and turns to his other monitor to work on sprites. He keeps a kitchen timer running so he remembers to check whether Claude is done.

The `idle_prompt` type of the `Notification` hook replaces the timer. In a terminal or background session, it fires about 60 seconds after Claude finishes responding. Two conditions apply: Kofi hasn't typed since, and no background agent, such as a background subagent, is still running.

```json
{
  "hooks": {
    "Notification": [
      {
        "matcher": "idle_prompt",
        "hooks": [
          { "type": "command", "command": "/path/to/idle-notification.sh" }
        ]
      }
    ]
  }
}
```

A session paused by a claude.ai usage limit is handled differently. Claude Code sends no `idle_prompt` while it waits for the limit to reset. When that wait ends on its own, one of the `quota_auto_resume_*` types fires in its place, and those need v2.1.234 or later.